**We've got a few people joining the team next week and I'd rather do this from code. Can the Claude API ask someone to join our organization, and can I then see who's been asked?**

It can do both, using the invite endpoints of the Organization API. Create Invite is `POST /v1/organizations/invites`, and it invites a user to join the organization by email. List Invites is `GET /v1/organizations/invites`, and it lists the organization's invites.

Keep the member limit in mind when sending several. Pending invites count toward the limit that Anthropic set for the organization, and the error for reaching it is `org_member_limit_exceeded`, with HTTP status 400.